**My path conflict error came back with `conflicting_memory_id` set to an empty string. Is that a bug, and how am I supposed to find the blocking memory?**

An empty value is part of how the field is defined. In a `memory_path_conflict_error` from the beta Memories API for Claude Managed Agents memory stores, `conflicting_memory_id` carries the ID of the memory that blocked the write, in the form `mem_...`. If that memory can't be identified, the field is an empty string.

When it is empty, retry the request. When it holds a `mem_...` ID, you know which memory to rename or delete to free the path, or to update if changing it was your goal.